A developer running a recipe assistant on the Claude API gets a complaint: the assistant told a user that a pasted recipe called for three eggs, when the text said two. Her first guess is a bug in her own code, but the logs show that the recipe reached the model intact.

This symptom is called hallucination. The term covers text from a language model that is factually incorrect or inconsistent with the context it was given, and the egg count is the second kind. Even the most advanced language models, Claude among them, can sometimes do this, and it can undermine the reliability of an AI-driven product.

Anthropic recommends specific techniques to minimize it. She can give Claude permission to admit uncertainty, ask it to cite a quote for each claim, and instruct it to use only the provided recipe rather than its general knowledge.